**What gets recorded when the example deployment workflow in plugin-dev is initialized, and where?**

State goes to `.claude/deployment-state.local.md`. The example state-carrying workflow (one where slash commands keep state between invocations) in the `advanced-workflows.md` reference of the command-development skill, in Anthropic's `claude-plugins-official` repository, begins with a deployment initialization command whose frontmatter sets `allowed-tools: Write, Bash(git:*)`. That command reads the current branch with !`git branch --show-current` and the latest commit with !`git log -1 --format=%H`. The state file's YAML frontmatter holds five fields, `initialized`, `branch`, `commit`, `timestamp` and `status`:

```markdown
---
initialized: true
branch: $(git branch --show-current)
commit: $(git log -1 --format=%H)
timestamp: $(date -u +%Y-%m-%dT%H:%M:%SZ)
status: initialized
---
```